**Q: Does destroying a workspace membership work the same for people and for service accounts?**

Almost. With the Anthropic Terraform provider, `terraform destroy` on `anthropic_workspace_member` removes the user from the workspace. On `anthropic_workspace_service_account`, it removes the service account from the workspace in the same way, with one exception. In the organization's default workspace, the service account isn't removed, and destroy only sets its role back to `workspace_user`. So after a teardown, expect the account to be gone from an ordinary workspace but still present in the default one with that role. Deletion protection, on by default for some resources, makes destroy stop with an error instead.